`seenIds`, a `Set<string>` of assistant message IDs, is the core of a TypeScript Claude Agent SDK pattern for counting main-loop input tokens. The test `!message.parent_tool_use_id` skips subagent messages, and the set makes each ID count once, since parallel tool calls share an ID. After the loop, `seenIds.size` is the number of steps (request/response cycles).

```typescript
import { query } from "@anthropic-ai/claude-agent-sdk";

const seenIds = new Set<string>();
let totalInputTokens = 0;

try {
  for await (const message of query({ prompt: "Summarize this project" })) {
    if (message.type === "assistant" && !message.parent_tool_use_id) {
      const msgId = message.message.id;
      if (!seenIds.has(msgId)) {
        seenIds.add(msgId);
        totalInputTokens += message.message.usage.input_tokens;
      }
    }
  }
} catch (error) {
  console.error(`Session ended with an error: ${error}`);
}

console.log(`Steps: ${seenIds.size}`);
```